**Turning off Microsoft 365 write actions also affects claude.ai**

An administrator who switches off a write action for Claude Desktop on 3P at the tenant level switches it off for the tenant's claude.ai users too. The remote Microsoft 365 connector and the claude.ai connector share one app, so a tenant-wide revocation reaches both. Either of two Microsoft Entra roles can do this: Application Administrator or Cloud Application Administrator. The step itself is revoking the write scope, for example `Mail.Send`, on the enterprise application named **M365 MCP Server for Claude**.